US-only inference does not alter the seat fees of a Claude Enterprise organization. The setting, offered on usage-based Enterprise plans, keeps Claude's model processing in the United States, and its added cost falls on usage alone. That cost is a rate of 1.1x standard API rates, charged for Claude Opus 4.6, Claude Sonnet 4.6, and later models.